After renaming a service from `menus` to `catering`, a developer at a school-meals provider typed the new name into the address that Claude uses to reach it. Claude shows no tools, and the proxy's logs hold no trace of the attempt.

That silence fits a name mismatch on an MCP tunnel in Claude Enterprise. The subdomain of the connector URL must match a route in each install of the tunnel stack, and a request for an unknown name never reaches the proxy. On Docker Compose there is a second place to look: the name must also be listed under `servers` in `config/tunnel-client.yaml`, in the install's deployment directory.

The developer has two fixes. One is correcting the connector URL so its subdomain is a name that is already routed. The other is adding the route for `catering` in each install. Research preview tunnels follow these steps only on release 3.0.0 or later.